A build for an online language-learning site fails on a type error in `src/utils.ts`. The developer already has an agent session with the repository mounted and the GitHub MCP server declared, and he wonders which call tells the agent to branch, commit and push.

In Claude Managed Agents (beta), the request is written in ordinary language and sent to the session as an event of type `user.message`. With the Python SDK:

```python
client.beta.sessions.events.send(
    session.id,
    events=[
        {
            "type": "user.message",
            "content": [
                {
                    "type": "text",
                    "text": "Fix the type error in src/utils.ts, commit it to a new branch, and push it.",
                },
            ],
        },
    ],
)
```

The session ID comes first, `events` is a list, and the instruction sits in a `text` content block. The GitHub MCP server lets the agent create branches, commit changes and push them. He can stream the session's events to follow and steer the agent as it works.